The key rules for legacy commands in Anthropic's create-cowork-plugin skill begin with audience: "Commands are instructions FOR Claude, not messages for the user. Write them as directives." The skill's example command body follows this, opening with a directive:

```markdown
Review @$1 for security vulnerabilities including:
```

A further rule covers paths. Files inside the Cowork plugin are referenced through `${CLAUDE_PLUGIN_ROOT}`, the plugin directory variable, so that the references are portable.